**Test user: role and email requirements**

A test user gives the approval for the test customer, the second Claude organization on which a developer first tries Linked billing (beta, Claude API). This person needs either the Admin role or the Billing role in the test customer's organization. Their Claude email address also has to be added to the OAuth app's **Test users** list, because until the app is live nobody outside that list can link it.